# Before and After: Four Behavior Changes in Claude Code

Releases 2.1.101 and 2.1.105 of Claude Code each changed what the tool lets through or lets continue. The table sets the earlier situation beside the new one.

| Area | Release | Earlier | After the release |
|---|---|---|---|
| Stalled API streams | 2.1.105 | Could hang indefinitely | Abort after 5 minutes of no data, then retry non-streaming |
| `WebFetch` on CSS-heavy pages | 2.1.105 | Content budget could be exhausted before actual text | `<style>` and `<script>` contents are stripped from fetched pages |
| Sensitive span attributes in beta tracing | 2.1.101 | Emitted without opt-in | Emitted only if opted in |
| Compaction | 2.1.105 | PreCompact hook support not yet added | Hooks can block compaction |

## How the four differ

Two of these changes describe what Claude Code does by itself. The stream timeout triggers once 5 minutes pass with no data, and `WebFetch`, the tool that retrieves web pages, drops style and script contents so that the budget lasts until the page's real text.

The other two depend on a choice made by the user. Beta tracing follows three variables from 2.1.101: `OTEL_LOG_USER_PROMPTS`, `OTEL_LOG_TOOL_DETAILS` and `OTEL_LOG_TOOL_CONTENT`. Without an opt-in, the sensitive attributes stay out of the spans. Blocking compaction depends on a PreCompact hook giving one of two signals, which are exit code 2 or this return value:

```json
{"decision":"block"}
```